**Q: Our metrics backend is filling up with separate series from Claude Code, seemingly one per session and per user account. Can I strip those IDs off?**

Two environment variables control those attributes in Claude Code's OpenTelemetry metrics and events, and both are on (`true`) unless you change them. `OTEL_METRICS_INCLUDE_SESSION_ID` governs `session.id`, plus `ccr.session.id` for cloud sessions. `OTEL_METRICS_INCLUDE_ACCOUNT_UUID` governs `user.account_uuid` and `user.account_id`. They exist to manage cardinality, meaning the number of distinct attribute values your backend has to track. Switch off either or both:

```bash
export OTEL_METRICS_INCLUDE_SESSION_ID=false
export OTEL_METRICS_INCLUDE_ACCOUNT_UUID=false
```

Keep in mind that the change removes the attributes from events as well as from metrics.